# Onboarding Memo: Your Remote Linux Development Box

Welcome to the team. You will reach your development box over SSH, and it has no browser, so signing in to the Claude API with Anthropic's `ant` CLI takes one extra flag.

Ordinarily `ant auth login` launches a browser, trades the sign-in for a short-lived token and stores the result as an OAuth profile, leaving no static key to look after. On your box, run this:

```sh
ant auth login --no-browser
```

`ant` prints the authorize URL and then accepts the resulting code back in the terminal.

Later `ant` commands find the profile by themselves, and so do the SDKs: a bare `Anthropic()` client with no arguments works after login. A script that reads `ANTHROPIC_API_KEY` directly is a different case, because the profile doesn't serve it.

One mismatch can catch you if your shell sets `XDG_CONFIG_HOME`. On Linux and macOS, `ant` then uses `$XDG_CONFIG_HOME/anthropic`, while the Python, Java, Ruby and PHP SDKs read `~/.config/anthropic/`. Your program either finds no login or finds an older one, and you see a 401 or a credential error even though `ant` works. To fix it, run `ant auth status`, copy the `Config dir` value and export it:

```sh
ant auth status
export ANTHROPIC_CONFIG_DIR="<Config dir from the output>"
```

Please keep this login for your own development work. When your code moves to CI, a server or a container, it should authenticate with Workload Identity Federation, since interactive login isn't intended for non-interactive workloads.